A startup's technical lead, Nkechi, wants live media from ordinary Zoom meetings and also from the calls that run in her product through Zoom's Video SDK. She asks whether this means two kinds of credentials and two streaming clients.

The Zoom plugin for Claude compares the products in its guide to RTMS, Zoom's flow for streaming live media to a server. The app type differs. Meetings and Webinars use a General App, which relies on OAuth. Video SDK uses a Video SDK App, which relies on an SDK Key and Secret. After the connection is made, though, the protocol is identical for all three products. Nkechi therefore needs a General App for the meetings and a Video SDK App for her product's sessions, while the code that performs handshakes, receives media and answers heartbeats follows the same protocol in each case.